**In the federated credential command for AKS, should I replace `api://AzureADTokenExchange` with my Claude app registration's ID? It looks like a placeholder.**

Leave it as written. `api://AzureADTokenExchange` is the fixed audience Microsoft Entra uses for incoming Kubernetes service account tokens, so `--audience api://AzureADTokenExchange` goes into `az identity federated-credential create` literally.

Two separate audiences are involved when a pod on Azure Kubernetes Service (AKS) reaches the Claude API through Entra Workload Identity. The fixed one applies to the first hop, where the pod's Kubernetes token is redeemed at Entra. The other is the app registration you created in your tenant to represent the Claude API. Its client ID appears as `aud` in the v2.0 token Entra issues, and your Anthropic federation rule matches that value. The two have no connection to each other.